# Meeting SDK and Video SDK Side by Side

In the partner-built Zoom plugin for Claude, part of Anthropic's knowledge-work-plugins GitHub repository, the `zoom-general` skill separates two SDK families. The Meeting SDK skills embed a Zoom meeting in an app's UI. The Video SDK skills are for a custom session product that is not a Zoom meeting.

| Target | Meeting SDK (embedded meetings) | Video SDK (custom sessions) |
|---|---|---|
| React Native | `zoom-meeting-sdk-react-native` + `zoom-oauth` | `zoom-video-sdk-react-native` + `zoom-oauth` |
| Electron desktop | `zoom-meeting-sdk-electron` + `zoom-oauth` | No use case listed |
| Flutter mobile | No use case listed | `zoom-video-sdk-flutter` + `zoom-oauth` |
| Native multi-platform | `zoom-meeting-sdk` + platform skills | `zoom-video-sdk` + platform skills |

Among the cross-platform frameworks, React Native has a common use case in both families: embedding meetings in iOS/Android apps, and building custom mobile video sessions. Electron appears for desktop meeting embeds and Flutter for custom mobile video sessions. All four of these framework cases include `zoom-oauth`.

The two native delivery use cases share a purpose, which is to align implementations under one auth/version strategy. They also share three platforms: Android, iOS and macOS. The fourth platform differs, with Unreal on the Meeting SDK side and Unity on the Video SDK side.

One use case serves either family. The Probe SDK Preflight Readiness Gate places browser, device and network diagnostics, along with a readiness policy, ahead of Meeting SDK or Video SDK joins. It uses `probe-sdk` with either `zoom-meeting-sdk` or `zoom-video-sdk`, matching the kind of join it precedes.